# Where version, beta, profile and workspace values go when counting tokens

When a Claude API token-counting call needs to carry an API version, a list of beta names, a user profile ID or a workspace ID, these values travel as headers. The version is sent in `anthropic-version`, the array of betas in `anthropic-beta`, the profile ID in `anthropic-user-profile-id`, and the workspace ID in `anthropic-workspace-id`. All four are optional headers on the beta endpoint `POST /v1/messages/count_tokens`; three are strings, while the beta header is an array.